Option D, called "ignore + preserve," is the no-reply path in the `/demand-received` skill of the litigation-legal plugin in Anthropic's claude-for-legal repository. The skill says it fits when the inbound demand is frivolous or its deadline creates no legal prejudice. Two cautions apply: silence can be used against the recipient in some contexts, with account stated given as an example, and a legal hold is still required. The next step is to issue a hold if one is not already in place, log the demand and move on:

```
/legal-hold --issue
```